A prompt audit reviews the prompt surface of a Claude API project: its prompts, skills and tool descriptions. In cost terms it is a sub-lever of input-token hygiene, one of the free wins that lower spend without lowering output quality. The claude-api skill offers the audit in two ways. The `prompt-audit` subcommand runs it alone, and the `cost-optimize` workflow runs it as one part of a holistic pass that also covers request shape, caching, loop structure, output, batching, effort and model.